# Claude Desktop 19.28495.1 and background agents in SSH sessions

Claude Desktop 19.28495.1 or later extends automatic continuation in SSH remote sessions to background agents. While the app stays open, it can start a fresh Claude Code engine on the host and tell Claude to continue when no turn was open but one of Claude's background agents was running as the old engine ended. It doesn't check first for commands the old engine left running, it stops after three continues or 24 hours, and it does this at most once between two of the user's messages.